Moving the sign-off logic of a ferry operator's crew-roster agent into its own Java file left two class names underlined in red, and the developer can't recall which package they came from.

For Claude Managed Agents, the Anthropic Java SDK keeps both in `com.anthropic.models.beta.sessions.events`:

```java
import com.anthropic.models.beta.sessions.events.BetaManagedAgentsAgentEvaluatedPermission;
import com.anthropic.models.beta.sessions.events.BetaManagedAgentsUserToolConfirmationEventParams;
```

The two classes split the job. `BetaManagedAgentsAgentEvaluatedPermission` serves detection: a tool call whose `evaluatedPermission()` equals `ASK` has paused and is waiting for the client's decision. `BetaManagedAgentsUserToolConfirmationEventParams` is the answer, an event that names the paused call and allows or denies it.

```java
var ask = Optional.of(BetaManagedAgentsAgentEvaluatedPermission.ASK);
var call = event.asAgentToolUse(); // after event.isAgentToolUse()
if (call.evaluatedPermission().equals(ask)) {
    var answer = BetaManagedAgentsUserToolConfirmationEventParams.builder()
        .toolUseId(call.id())
        .result(BetaManagedAgentsUserToolConfirmationEventParams.Result.DENY)
        .build();
}
```

The file also needs `java.util.Optional`, and `answer` still has to be sent through `client.beta().sessions().events().send(...)`.